A nonprofit's communications director wants her assistant to send supporters a digest every morning and also to check back if a guest writer hasn't answered an email. Neither job begins with her typing anything, and her developer asks how to store them.

In Anthropic's guide "Building always-on agents" (November 13, 2026), these are timers, which together with the event inbox (a durable list of events) let agents be proactive. Timers generally fall into two categories. A follow-up is a deadline the agent sets for itself, such as checking in on a reply. A schedule is a recurring task on a known cadence, such as a daily newsletter. Timers live in their own durable store, usually another database table, because the inbox should only hold events ready to be worked on. The two types can share a similar schema, but a schedule must also track its recurrence.